`BetaClaudeTagSettings`, the beta Claude Tag API's settings object, treats null in three ways when `include_inherited` is used. The fields `enabled` and `guest_policy` are never null. The fields `instructions`, `model` and `environment_id` are null when no settings level sets them. Finally, `reply_mode` is null unless the Slack channel itself stores one, which matches the rule that a channel alone stores a reply mode.